**Q: We ran the setup conversation last week. Am I right that data-consolidate won't keep asking me where our export folder lives?**

Yes. In the Claude for Manufacturing plugin, the `onboarding` skill owns the export folder path, the inventory of files in it, and the refresh cadence. The data-consolidate skill reads those three things from the `## Plant context` block, which `onboarding` writes, instead of asking you. The case where no plant profile exists is handled differently: data-consolidate asks for the folder path a single time, carries that answer through the rest of the run, and offers to run `onboarding` so that the next run has no need to ask.